# Design note: different Claude Code policies for different developer groups

**Goal.** A platform team and a mobile team need different Claude Code managed settings, the policy an organization deploys to developers' machines.

**Endpoint-managed option.** Endpoint-managed settings is the shared name for MDM-delivered policy and the `managed-settings.json` file, both of which store the policy on the developer's device. A file or MDM profile gives everyone it reaches one policy. Two groups therefore require two files or two profiles, each deployed to its own group.

**Server-managed option.** With server-managed settings, Claude Code fetches the policy, once at startup and then by polling hourly. They are delivered in the claude.ai admin console or on a self-hosted Claude apps gateway, and they suit an organization that wants to change policy for a claude.ai organization in one place without touching each machine. Two routes support groups:

* On an Enterprise plan, server-managed settings can give each group its own configuration.
* A self-hosted Claude apps gateway delivers managed settings per IdP (identity provider) group.

**Constraint to check before choosing.** Some keys are tied to particular sources. If either team's policy uses one of them, read the Scope line in that key's settings reference entry first:

| Group | Keys |
| :- | :- |
| Sign-in keys | `enforceAnthropicSignIn`, `allowedAdminConsoleOrgUUIDs` |
| Gateway login keys | `forceLoginGatewayUrl`, `gatewayInternalNetworks`, `inferenceIdpOidc`, and `forceLoginMethod` set to `"gateway"` |
| Delivery controls | `policyHelper`, `wslInheritsWindowsSettings`, `managedSourcesBehavior` |

**Proposal.** An organization on an Enterprise plan that wants central control uses per-group server-managed configuration. One that prefers policy stored on devices maintains a separate file or profile for each team.